**The Windows `.msix` package for Claude Desktop on 3P**

The `.msix` package is the Windows installer format for Claude Desktop on third-party (3P), which is the standard Claude Desktop app plus a managed configuration that activates third-party inference mode. Installing this package requires administrator rights. Administrators provision it for all users of each device. Once that is done, every user of the device, including standard users, gets the app after the next sign-in to Windows.